**Who sets up repository access for a channel**

Getting Claude to work on a github.com repository from a channel, in a Claude Code self-hosted environment (public beta, Team and Enterprise plans), involves specific roles. The setup begins on GitHub, where the owning organization or account needs the Claude GitHub App installed with that repository included. Next, linking the GitHub organization to the Claude organization requires a person who is both a Claude organization Owner and an owner on the GitHub side. Granting the repository to the channel falls to an Owner or a holder of the Claude Tag Admin permission. Afterward, open a new Claude Tag thread and name the repository in its first message.